**Getting a local host's scheduled-task fire honored**

A local host that declares a scheduled-task fire must have launched the process itself with `CLAUDE_CODE_HOST_SCHEDULED_RUN=1`; in any other process the declaration is not honored. This rule arrived in release 0.3.280 of the Claude Agent SDK for TypeScript, together with a new optional field on the `SDKMessageOrigin` of task notifications. That field is called `fireReason`.